**Q: I love using Claude Code in VS Code, but two things bug me: good answers get buried in the chat, and I can't find a way to open Claude when I have no file open. Any fixes?**

Claude Code 2.1.286, from September 30, 2026, addressed both in the VS Code extension.

For buried answers, it added bookmarks. You save Claude's responses and keep them in view in a Bookmarks side panel.

For the empty-editor problem, it changed the "✻ Claude Code" status bar item to show in every window, so that Claude could be opened even when no file is open. Look for that item in the VS Code status bar and open Claude from there.